**Disabling thinking on Claude Opus 5 with max effort**

*Claude Opus 5, Messages API. Thinking disabled plus effort `max` returns 400. Which part is wrong?*

The combination is the problem. Claude Opus 5 accepts `"thinking": {"type": "disabled"}` only when effort, set in `output_config.effort`, is `high` or lower. Pair it with `xhigh` or `max` and the API rejects the request with a 400.

If running without thinking matters more, bring the effort down:

```json
"thinking": {"type": "disabled"},
"output_config": {"effort": "high"}
```

If you need `xhigh` or `max`, keep thinking on by omitting `thinking` or sending `{"type": "adaptive"}`. This rule is specific to Claude Opus 5. On Claude Opus 5.6, Claude Sonnet 5.6 and Claude Opus 5.5, `disabled` returns a 400 at every effort level.